Writing an access check for Acme's changelog summarizer, a developer referred to `sub` and `ref` as bare names and wondered what else was available to test, such as details of the incoming request.

The check is the `condition` of a Workload Identity Federation rule: a Common Expression Language (CEL) expression that must evaluate to `true` before Anthropic exchanges the JWT for a Claude API token. It can read a single variable, `claims`. That variable is a map holding the full decoded JWT claim set, and nested objects appear as nested maps. Every value is therefore reached through `claims`:

```text
claims.sub.startsWith("repo:acme-corp/") && claims.ref in ["refs/heads/main", "refs/heads/release"]
```

This passes when `sub` begins with `repo:acme-corp/` and `ref` is one of the two listed branches. CEL conditions are security boundaries, so an expression that is looser than intended widens access.